Going back to an earlier certificate authority (CA) on a Claude Enterprise MCP tunnel can leave a proxy, possibly one on an added host, serving a certificate from the CA you abandoned. When the engineer lists the CAs that should be on the tunnel after a token leak and that possibility exists, the list needs one more entry: the fingerprint of the new CA.